A Claude Code user cannot reach Asana through a zero-config connection on V2; each person supplies a client_id and client_secret of their own, taken from an Asana OAuth app they create. The cause is a missing feature: Dynamic Client Registration is not supported by Asana's V2 MCP server at `https://mcp.asana.com/v2/mcp`. Both the README and the `/asana-setup` command of the Asana plugin in anthropics/claude-plugins-official state this requirement.